**I'm reading through business-pulse before adapting it. Which supporting files does it lean on, and what's in each?**

The business-pulse skill in Anthropic's small-business plugin (GitHub repository anthropics/knowledge-work-plugins) points to five reference files.

- `reference/data_sources.md` holds the exact mapping from connector tool to metric, with fallbacks.
- `reference/thresholds.md` sets the green, yellow and red cutoffs, which are tunable per owner.
- `reference/output_template.md` defines the exact markdown structure of the pulse, and the skill says not to deviate from it.
- `reference/gotchas.md` records known failure modes, such as QuickBooks states, Gmail auth and Slack write.
- `reference/v2_sources.md` gives the mapping for added sources, such as Shopify and the ledgers (MYOB, NetSuite, QuickBooks, Xero and Zoho Books).